**Persistence of background session state**

Background session state in Claude Code is stored on disk, so it survives auto-updates and restarts of the supervisor, the separate process that runs background sessions for agent view (research preview). Sleep is also safe: when the machine wakes, session processes resume and the supervisor reconnects to them rather than counting the gap as idle time. A shutdown is different and still stops any sessions that were running.